An agency that builds booking sites for gyms maintains projects in half a dozen languages. It pays for Claude through its AWS account, and a new hire is assembling a setup checklist with the right package for each stack.

The product is Claude Platform on AWS, and its SDK client, currently in beta, installs differently in each language:

```bash
# Python
pip install -U "anthropic[aws]"
# TypeScript
npm install @anthropic-ai/aws-sdk
# C#
dotnet add package Anthropic.Aws
# Go
go get github.com/anthropics/anthropic-sdk-go/v2/aws
# PHP
composer require anthropic-ai/sdk aws/aws-sdk-php
# Ruby
gem install anthropic aws-sdk-core
```

The Python command adds the `aws` extra to the `anthropic` package. PHP and Ruby each install two packages, the Anthropic SDK together with an AWS one. Once installed, the client handles SigV4 request signing, builds the base URL from the region, and sends the `anthropic-workspace-id` header that identifies the target workspace.